A freelance web developer spends part of every week doing the same browser chores by hand: opening sites, clicking through menus, copying values into notes. She already works in Claude Code and wonders whether she could hand those chores over without writing automation scripts.

Stagehand, a plugin listed in the Claude marketplace, is built for this. It brings browser automation to Claude Code, which means a web browser can be controlled through natural language. Its listing names three jobs: automating web tasks, extracting data, and navigating websites. In practice she describes the task to Claude in ordinary sentences, such as which site to open and what information to pull from it, and the Stagehand plugin supplies the browser control that carries the request out.